**Enforcing limits on an autonomous coding agent**

Security checks on the agent's tool calls are implemented as hooks that run before and after each call, among them `bash_security_hook` for bash commands and `universal_path_security_hook` for file operations. They live in `src/security.py`. The security allowlists, along with model and port constants, are kept in `src/config.py`. Token usage and cost limits are tracked by `token_tracker.py`, and heartbeat metrics are published by `cloudwatch_metrics.py`. These are core modules of the harness in anthropics/riv2025-long-horizon-coding-agent-demo.